`/claude-for-msft-365-install:bootstrap` is a command in the claude-for-msft-365-install plugin, which lives in Anthropic's anthropics/financial-services repository on GitHub. It helps an admin build a bootstrap endpoint, a service that hands the Claude Office add-in per-user MCP servers, skills and dynamic config. The admin installs the plugin first and then runs the command inside the session.

```bash
claude plugin marketplace add anthropics/financial-services   # if not already added
claude plugin install claude-for-msft-365-install@claude-for-financial-services
```